"Accuracy is everything," says the product lead of a physics tutoring app. The developer responds with a plan: three agents solve each homework problem, a fourth tallies the votes, and a fifth audits the winner.

Claude Managed Agents (beta) does let a coordinator agent delegate to a roster, meaning a list of subagents, but a roster is meant for work that splits into independent pieces. An agent that handles questions or problems one at a time, such as a tutoring solver, a support agent or Q&A over documents, should work out each answer itself. Extra solvers, checkers, voters or auditors that redo or grade the same answer don't belong on its roster, because each extra pass multiplies the cost of every answer. That holds however strongly accuracy is stressed.

The better plan is one agent with the materials it needs, a `system` prompt telling it to check its work before replying, and raised effort.